**`client.organization.analytics.apps.chat.projects.list`**

This Anthropic TypeScript SDK method lists an organization's analytics for chat app projects. It takes a parameters object, calls GET /v1/organizations/analytics/apps/chat/projects and returns an `AnalyticsProjectActivitiesPageCursor`. The property chain `analytics.apps.chat.projects` follows the segments of the URL path in the same order.

```ts
client.organization.analytics.apps.chat.projects.list({ ...params }) // -> AnalyticsProjectActivitiesPageCursor
```